**A pairing session: where the advisor fits among an agent's tools**

Two engineers were adding Claude's beta advisor tool to a Python agent on the Messages API. The tool lets the executor, the model carrying out the task, consult a stronger advisor model.

Priya asked whether the advisor needed a separate request. Tomás said it did not, and showed the single array that holds server-side and client-side tools together:

```python
tools = [
    {"type": "web_search_20250305", "name": "web_search", "max_uses": 5},
    {"type": "advisor_20260301", "name": "advisor", "model": "claude-opus-5-6"},
    {
        "name": "run_bash",
        "description": "Run a bash command",
        "input_schema": {
            "type": "object",
            "properties": {"command": {"type": "string"}},
        },
    },
]
```

"Within one turn the executor can search, ask the advisor and call `run_bash`," he said. "What the advisor proposes can influence which tool comes next."

Priya mentioned that she planned to add a todo list tool. "That one plans too," Tomás replied, "so order matters. Prompt the executor to call the advisor before any planner-like tool, and the advisor's plan funnels into the list. Anthropic's suggested system prompt supports calling early, but the sentence that points at your todo tool is yours to add."

She wondered whether the extra calls would simply cost more. He explained that on coding and agent tasks the advisor yields higher intelligence at similar cost when it reduces tool calls and conversation length. Two timings produce that effect. One is a first call made early, after a few exploratory reads. The other, on difficult tasks, is a last call made once file writes and test outputs appear in the transcript.